**Switching MCP servers on and off quickly in Claude Code**

For a quick way to toggle all MCP servers, Claude Code 2.0.60 enabled a pair of slash commands, one that turns servers on and one that turns them off:

```
/mcp enable [server-name]
/mcp disable [server-name]
```

A separate change in that release concerned pre-approved websites. For those sites the summarization step is skipped, the result of an update to Claude Code's Fetch.